The identity provider sign-out is the first step in responding to a lost or stolen device in Claude Enterprise. Sign the person out of the identity provider, or disable their account there, before calling the Admin API's beta endpoint `POST /v1/organizations/users/{user_id}/sign_out`. Skipping this step leaves two routes open: whoever has the device can sign in to Claude again through the identity provider session on that device or through the person's mailbox.